**Catching the matches that embeddings overlook**

Exact terms in a user's question can slip past semantic search, because that method ranks passages by conceptual similarity. A RAG (retrieval-augmented generation) system built with the Claude API can cover the gap by adding a lexical search that looks for the terms themselves. The popular algorithm that Claude Academy teaches for this lexical side is Best Match 25, usually written BM25.